**Our gateway counts tokens before every Claude call, so I want it to read the token counting rate limit at startup. Since `token_count` is an accepted filter, that should work, right?**

It won't give you a number. The Rate Limits API treats `token_count` as a valid value for the `group_type` query parameter, but the response's `data` list is empty. The same happens with `files` and `skills`. Neither the organization list endpoint nor the workspace list endpoint returns the limits for the Token Counting API, the Files API, or the Skills API.

An empty list for those three filters is expected behavior, and it tells your gateway nothing about those APIs' limits. The remaining filter values are `model_group`, `batch`, and `web_search`.